No Compliance API key is used to read the Activity Feed on Claude Platform on AWS. Every request for the feed, including one for the `anthropic_access` events that record Anthropic personnel viewing your data, carries a signature made with your AWS credentials. For the read to be permitted, the IAM principal behind those credentials must have the action `aws-external-anthropic:ListComplianceActivities`.